Two of the three device IDs have a fallback and one does not. When no matching entry turns up, `cameraId` and `micId` take the value `"default"`, whereas `speakerId` is assigned without a fallback:

```javascript
const cameraId = devices.devices?.find((d) => d.kind === "videoinput")?.deviceId || "default";
const micId = devices.devices?.find((d) => d.kind === "audioinput")?.deviceId || "default";
const speakerId = devices.devices?.find((d) => d.kind === "audiooutput")?.deviceId;
```

Each line takes the first listed device of the matching `kind`: `"videoinput"` for cameras, `"audioinput"` for microphones, `"audiooutput"` for speakers. This selection logic belongs to the Zoom plugin's Diagnostic Page Pattern example for the Zoom Probe SDK.